**Q: Can I switch off the skills that ship with Claude Code? I never use `/batch`, and I always assumed the bundled ones were permanent.**

You can turn them off. Claude Code 2.1.359, released January 5, 2027, added bundled skills to the Built-in tab of `/plugin`. Bundled skills are the ones that come with Claude Code, such as `/code-review`, `/loop` and `/batch`.

To drop one, run `/plugin`, go to the Built-in tab, and turn off the skill that you don't want. You choose which ones to disable, so you can turn off `/batch` and keep `/code-review` and `/loop`. If the bundled skills aren't listed in that tab, check with `claude --version` that you have 2.1.359 or later.